**The TestDino `health` check**

The `health` call is how the TestDino README suggests verifying access after the TestDino MCP server has been added to an AI agent's config. In a new chat, the user sends:

```text
Use the TestDino connector. Call health and tell me which projects I have access to.
```

The reply should contain three things: the user's identity, the connector scope, and the `projectId` values that can be used in follow-up prompts.